**`peer-video-state-change` in the Zoom plugin's Vue 3 Video SDK example**

`peer-video-state-change` is the Zoom Video SDK client event that the Zoom plugin's Vue 3 example handles with `handleVideoChange`. Its payload carries `action` and `userId`. An `action` of `'Start'` leads to `attachVideo` at `VideoQuality.Video_360P`, with the returned element appended to the video container; any other `action` leads to `detachVideo`. The handler returns early if the stream or container is missing.

```typescript
const handleVideoChange = async (payload: { action: string; userId: number }) => {
  if (!stream.value || !videoContainer.value) return;

  if (payload.action === 'Start') {
    const element = await stream.value.attachVideo(
      payload.userId,
      VideoQuality.Video_360P
    );
    videoContainer.value.appendChild(element);
  } else {
    await stream.value.detachVideo(payload.userId);
  }
};
```